**Grader said `needs_revision`. Is it my job to resubmit the task?**

Our service treats that value as an error and pages someone. It feels wrong, but nobody here knows what Claude Managed Agents does next.

**Answer:** Nothing needs resubmitting. The `result` field of a `span.outcome_evaluation_end` event in Managed Agents (beta) tells you what occurs after a grading round. With `needs_revision`, the agent starts a new iteration cycle, and the grader's feedback on which rubric criteria passed or failed is handed back to it for that attempt. Treat the value as work still in progress.

The value to treat as success is `satisfied`. It means the artifact meets the rubric, and the session then transitions to `idle`.